An unreachable key management service for a customer-managed key (CMEK) triggers no notification on Claude Platform: no one is told. Revoking or disabling the key is different, since Anthropic usually sends an email in that case. The remedy for the outage is to restore access to your key management service. A CMEK is the key you hold there to encrypt a workspace's data, accessed through Enterprise Frontier Safeguards (beta) or Enterprise Data Controls.